# Code review: onboarding commands for Claude Code on macOS and Linux

The team works behind a corporate proxy, and the draft tells every new hire to paste this:

```bash
export HTTPS_PROXY=http://proxy.example.com:8080
curl -fsSL https://claude.ai/install.sh | bash
printf '\nexport PATH="$HOME/.local/bin:$PATH"\n' >> ~/.bashrc
```

**Set both proxy variables.** Add `export HTTP_PROXY=http://proxy.example.com:8080` before the installer runs, so that `HTTP_PROXY` and `HTTPS_PROXY` are both defined. The real address comes from IT or from the browser's proxy settings.

**Stop hard-coding `~/.bashrc`.** The third line adds the install folder to PATH, the list of directories that the shell searches, but this file suits only Bash on Linux. Zsh, the macOS default, needs `~/.zshrc`. Bash on macOS needs `~/.bash_profile`, since Terminal launches it as a login shell that skips `~/.bashrc` and reads just the first existing file among `~/.bash_profile`, `~/.bash_login` and `~/.profile`. People who have one of the latter two and no `~/.bash_profile` should append to the file they have. Users of fish or Nushell add `~/.local/bin` in their shell's own syntax and restart the terminal.

**Apply and verify.** Say that the edit is permanent, is needed once, and prints nothing on success. For Zsh, the ending becomes:

```bash
printf '\nexport PATH="$HOME/.local/bin:$PATH"\n' >> ~/.zshrc
source ~/.zshrc
claude --version
```

**Add a fallback note.** Windows that were already open keep the old PATH, and editor terminals inherit the editor's PATH, so open a new window or restart the editor. Running `grep -n '.local/bin' ~/.zshrc` with the right file name confirms that the line was saved, and `echo $0` reveals the shell in case the line went to another shell's file.